`ca.crt` in the Helm certificate check comes from different places depending on which certificate authority (CA) a Claude Enterprise MCP tunnel is replacing. With your own CA, it is the new file you created. With a setup-created CA, first extract it, overwriting any `ca.crt` in the current directory:

```bash
kubectl -n mcp-tunnel get secret mcp-tunnel -o jsonpath='{.data.ca\.crt}' | base64 -d > ca.crt
```

Both cases then run the same check and restart. Revoke nothing unless it prints `OK`.

```bash
kubectl -n mcp-tunnel get secret mcp-tunnel -o jsonpath='{.data.tls\.crt}' | base64 -d |
  openssl verify -no-CApath -no-CAstore -CAfile ca.crt &&
  kubectl -n mcp-tunnel rollout restart deployment/mcp-tunnel &&
  kubectl -n mcp-tunnel rollout status deployment/mcp-tunnel
```